# Code Review: Header Annotations in an MCP Event Descriptor

The change under review adds an `incident.created` event type to a server that implements the MCP Events extension proposal (SEP-3415, created 2026-10-05, status Final). The descriptor's `inputSchema` defines the subscription arguments:

```jsonc
"inputSchema": {
  "type": "object",
  "properties": {
    "region": { "type": "string", "x-mcp-header": "Region" },
    "severity": { "type": "string" }
  }
}
```

**On annotating `region`: approved.** A server MAY put `x-mcp-header` on event arguments. It is the annotation that Streamable HTTP already defines for tool parameters, and it lets intermediaries route and apply policy on values such as a region or a tenant without parsing the body. A Streamable HTTP client that polls with the region `us-west1` will send:

```http
POST /mcp HTTP/1.1
Mcp-Method: events/poll
Mcp-Name: incident.created
Mcp-Param-Region: us-west1
```

The annotation value `Region` becomes the suffix of `Mcp-Param-Region`. The `severity` property is not annotated, so it produces no header.

**On the follow-up that annotates a sender-address filter for a mail event: please drop it.** Network intermediaries can see header values, and servers SHOULD NOT annotate arguments that may hold sensitive data. A filter on a sender address is the proposal's own example of such an argument.

**On validating annotation values: add a check before release.** Values of `x-mcp-header` on event types are bound by the same constraints that the Streamable HTTP transport sets for tools. Under those rules a client MUST exclude an event type with violating annotations from the result of `events/list`, and it SHOULD log a warning. One bad annotation therefore makes the whole event type disappear from that client's list.

SEP-3415 preserves the design as accepted, so compare the final descriptor with the current MCP specification.